Putting a Claude Tag Bundle into the Slack channel `slch_01SvpyRQK3nN6eH9uhRA7n1q` from a shell takes one curl command. The Bundle's ID goes in the URL, the API key goes in a bearer `Authorization` header, and the two body fields, `type` and `slack_channel_id`, are top-level JSON keys. The command below calls the Claude API's beta Attach Bundle endpoint.

```bash
curl https://api.anthropic.com/v1/organizations/claude_tag/bundles/$BUNDLE_ID/targets \
  -H 'Content-Type: application/json' \
  -H 'anthropic-version: 2026-10-21' \
  -H 'anthropic-beta: experimental-claude-tag-2026-10-21' \
  -H "Authorization: Bearer $ANTHROPIC_API_KEY" \
  -d '{"slack_channel_id": "slch_01SvpyRQK3nN6eH9uhRA7n1q", "type": "slack_channel"}'
```